**`--review` mode of the law-student flashcards skill**

`--review` is the deck-browsing mode of `/law-student:flashcards`, a skill in the law-student plugin of Anthropic's claude-for-legal repository. It shows all cards in a subject, grouped by bucket, the progress level (new, learning, review or mastered) that each card currently holds. The mode is useful for scanning what is in the deck and for manually adjusting the content of cards.